**The verification POST: network rules and error reporting (MCP Events)**

The verification POST is the request with which an MCP server challenges a webhook callback URL before activating delivery. The MCP Events extension (SEP-3415, created 2026-10-05) says it MUST travel the same path, hardened against server-side request forgery (SSRF), as event deliveries: the IP address is validated at delivery time and redirects are not followed. It SHOULD also be rate-limited per destination host. Failures are exposed only through the `lastError` category `challenge_failed`, and raw responses from the endpoint are never passed on.